**Which namespaces do I import at the top of the file?**

*I copied a PHP snippet for Claude structured outputs from a colleague's chat message, and the `use` lines were cut off. It mentions a trait, an interface and an attribute.*

A model with constraints in the Claude PHP SDK imports three names, each from a different namespace under `Anthropic\Lib`:

```php
use Anthropic\Lib\Attributes\Constrained;
use Anthropic\Lib\Concerns\StructuredOutputModelTrait;
use Anthropic\Lib\Contracts\StructuredOutputModel;

class Review implements StructuredOutputModel
{
    use StructuredOutputModelTrait;

    #[Constrained(description: 'Star rating', minimum: 1, maximum: 5)]
    public int $stars;
}
```

`Constrained`, from `Attributes`, is the attribute you place above a property to add constraints. `StructuredOutputModelTrait`, from `Concerns`, is the trait that the class uses in its body. `StructuredOutputModel`, from `Contracts`, is the interface that the class implements. The trait and interface names differ only by the `Trait` suffix, so check the namespaces.